**Remote MCP servers as intermediaries**

A remote MCP server sits between Claude and an external application, acting as an intermediary. MCP stands for Model Context Protocol, an open standard created by Anthropic for connecting AI applications to tools and data. Users add these servers to Claude as custom connectors, which can point to services that Anthropic hasn't verified. Claude should be connected only to servers built and hosted by organizations and applications that the user trusts.